Same button, same status code, different wording: a landscaping franchise's admin panel removes finished Claude projects, and its developer sees two refusal messages without knowing why.

In Claude Platform's Compliance API, `DELETE /v1/compliance/apps/projects/{project_id}` has two 409 Conflict responses, both of type `invalid_request_error`. The kind of project determines which one arrives. A classic project, where `is_coordinated` is `false`, returns this when chats remain:

```text
The "claude_proj_01KGp4eZNug9ri4kE35RSppq" project cannot be deleted as it has chats attached to it. Delete or detach all chats, and try deleting the project again.
```

A project in the new projects experience returns:

```text
The "chan_01Hq7ZkXw3Tn5vB8mRc2LdPy" project was not deleted as it has sessions attached to it that this API cannot delete.
```

The panel can fix the first by deleting the chats and retrying. The second repeats until its cause is removed, which can require action from the project's owner in Claude.